An on-call engineer submitted a query to Redshift, received an ID back, and now needs to know whether the query is waiting, running, done or broken. The Amazon Redshift Data API answers through `DescribeStatement`, as described in the redshift plugin of Anthropic's claude-tag-plugins repository. The request is only the ID:

```json
{"Id": "..."}
```

The response has a `Status` field that moves from `SUBMITTED` to `PICKED` to `STARTED` and then ends in one of three values: `FINISHED`, `FAILED` or `ABORTED`. A script that waits on the statement can stop checking once it sees any of those three.

When the status is `FAILED`, the `Error` field carries the SQL error message, which tells him what went wrong. On success, `Error` is empty.